The cold-start-interview skill in the `regulatory-legal` plugin (Anthropic's `claude-for-legal` repository) builds a fresh professional profile from the user's answers only. It tells Claude not to read the user's personal Claude history, other conversations or home-directory CLAUDE.md. When something relevant came up earlier in the same conversation, such as a regulator or the user's sector, Claude is to ask before using it. The skill's rule is that nothing is folded into the configuration unless the user types it or approves it.